A vintage-synthesizer dealer has a Python assistant that searches the web for model histories. Long chats fill up with stale search results and old reasoning, and the dealer wants both thinned out automatically.

Context editing, a Claude API beta, handles this on the server with two strategies in one request. This call to Claude Opus 5.6 lists the thinking strategy first, as required:

```python
response = client.beta.messages.create(
    model="claude-opus-5-6",
    max_tokens=16000,
    messages=[{"role": "user", "content": "Research early analog drum machines."}],
    tools=[{"type": "web_search_20250305", "name": "web_search", "max_uses": 5}],
    betas=["context-management-2025-06-27"],
    context_management={
        "edits": [
            {
                "type": "clear_thinking_20251015",
                "keep": {"type": "thinking_turns", "value": 2},
            },
            {
                "type": "clear_tool_uses_20250919",
                "trigger": {"type": "input_tokens", "value": 50000},
                "keep": {"type": "tool_uses", "value": 5},
            },
        ]
    },
)
```

Thinking blocks survive for 2 assistant turns, a count that includes the turn in progress. After the prompt passes 50,000 input tokens, tool result clearing begins and the 5 newest tool uses are kept.